**Q: Can I hardcode Anthropic's IP addresses in my Terraform firewall module, or do they rotate? Also, which list covers calls to my MCP server?**

Hardcoding is workable for the published ranges. Anthropic services use fixed IP addresses in both directions, and those addresses don't change without notice. Be aware that some traffic uses other addresses outside the fixed lists.

The two lists are labeled as Anthropic sees the traffic. "Outbound" means Anthropic is the one opening the connection, so a call arriving at your MCP server comes from an outbound address. "Inbound" means your network opens the connection, as it does when reaching the Claude API, Claude Console or claude.ai. For your MCP server, the outbound list is the one you want.